**Q: I keep flipping between my browser tabs and Claude. Is there any way to have the other app and Claude on one screen?**

For supported tools, yes. On November 10, 2026, Anthropic announced that its partners can embed their apps directly in Claude, so you and Claude can work in the same tool, on the same screen, without switching tabs. The feature depends on the connector, the integration that links a given tool to Claude. Where a connector supports it, you can open the tool beside your conversation or expand it to full screen. You can then ask Claude to work alongside you and make changes directly in that tool.